**Q: I'm new to coding and symptoms confuse me. Sometimes back pain gets a code and sometimes a headache doesn't. What rule does Anthropic's icd10-cm-skill follow?**

The icd10-cm-skill in the Claude for Healthcare plugin codes a symptom when the patient came in for that symptom and the visit ends with no established diagnosis. The symptom then becomes the first-listed diagnosis, as with low back pain (M54.5x) or joint pain (M25.5xx). The skill calls this "the only time a symptom is coded."

A symptom that comes along with a coded diagnosis is treated as part of that diagnosis and is never coded separately. The skill's examples are headache with a coded neck injury, dizziness with coded vertigo, and fatigue with coded anemia.